A genealogy app sends the Claude API everything from a single name to an entire scanned family archive. Its developer divided last month's cost by last month's tokens using the Usage and Cost Analytics API and plans to plug the result into a forecast.

One more check is needed first if the model has long context pricing, the Pricing page's term for prices that change with prompt length. For such a model, a rate derived from `GET /v1/organizations/analytics/cost` (cents) divided by `GET /v1/organizations/analytics/usage` token counts must be checked against Anthropic's Pricing page before it is used. Grouping both reads by `context_window`, alongside `model` and `service_tier`, belongs in the derivation wherever prices differ by it, and the comparison with the Pricing page still applies to the result.